At a logistics firm, dispatchers wait on a Claude agent before releasing trucks, and the operations director says speed and correctness matter more than the API bill. Opus 5.5 with fast mode, the Claude API option that speeds up output, matches that priority. In the final test of the Claude latency optimization cookbook (November 2, 2026), it had the shortest task times of any model: p50 of 2.3–3.7s and p90 of 5.1–7.1s. All twelve of its settings, covering low, medium and high effort with prefetch and bigger pages on or off, cleared the 95% bar, scoring 96.9–100.0%. It was also the most expensive, at about $0.056–$0.080 per task. The only setting to score 100.0% was Opus 5.5 at high effort with fast mode and no loop changes (p50 3.7s, $0.0804). Results may differ between runs as service conditions change.